Context isolation describes how threads relate in a Claude Managed Agents (beta) multiagent session. A thread is the event stream in which one agent runs. All threads work in the same filesystem, yet each one has a conversation history and tools of its own, and neither is shared with the others. A subagent therefore has two ways to learn what it should act on: the coordinator (the delegating agent) states it in the delegated message, or the coordinator writes it to disk for the subagent to read.